`seedance-2.0-i2v`, Seedance 2.0 Image-to-Video, accepts exactly one input image in the QuickDesign CLI, supplied with the `--image` flag. The QuickDesign skill's model card lists the array inputs that it lacks: there is no `image_urls[]` array for several images, no `audio_urls[]` for audio, and no `video_urls[]` for video. A single `--image` is the only such input the model takes.